**Did outside law firms build any of the artifacts in Claude's legal gallery, or is it all Anthropic's work?**

Outside firms built some. Anthropic partnered with legal tech companies and law firms to create artifacts, which are interactive tools used in Claude, for the Claude for Legal gallery, where legal professionals can discover, test, and adapt them.

Goodwin built AI Governance Benchmark, which benchmarks a company's approach to AI governance to surface potential gaps. Foley & Lardner built Obligations Checker, which reviews agreements for the obligations of both parties, helps validate expectations pre-closing, and helps track expectations post-closing. On October 28, 2026, Anthropic also said more artifacts were coming from Legora and Orrick.